**Two tasks the support-desk as-tool plan proposed adding**

A serial number supplied late and a serial number that does not exist were both untested cases in the support-desk eval of Anthropic's single-agent-loop-kit when its as-tool plan was written on 2026-10-09. The first proposed task, a heavy one, would take the serial on turn 2 and be graded on error code E42 and the brush-roll fix. The second, a light one, would be graded on saying the device was not found, leaving out E42 and making no writes. Both were offered only as tasks to add if wanted, covering gaps in testing the `diagnostics` subagent.